The reference implementation of Claude's computer use tool runs its entire computing environment inside a Docker container. That covers the virtual display, the desktop environment, the applications, the tool implementations and the agent loop that relays actions and results. The container is there for security and isolation. Port mappings on the container make it possible to view the environment and interact with it.